**When I type into the Claude Academy search box, where does that text actually go? Is Anthropic storing it?**

It depends on the search mode. Claude Academy can use semantic search, which matches pages to the meaning of your query and not only its keywords. When it does, a line under the search box says "Search finds the most relevant pages for what you're looking for."

In that mode, your text is sent as you type to Google Cloud, one of Anthropic's service providers, and the result is used to rank pages. Anthropic doesn't log the search text or save it to a database. The search service does hold recent searches in memory so that it can answer repeats faster.